The fallback request issued by the Anthropic SDK's refusal-fallback middleware travels a shorter path than the original. Middleware is code registered on the client to intercept requests and responses, and it runs in registration order. After Claude declines a `client.beta.messages` call with `stop_reason: "refusal"`, the resend to the fallback model enters only the middleware registered later than the refusal-fallback middleware. With the order logging, refusal-fallback, timing, the timing middleware handles the second request and the logging middleware never receives it.